**Returning early instead of waiting for input**

An MCP (Model Context Protocol) tool that cannot count on one process serving every call rebuilds its context from the incoming request and returns early when it lacks information. Saved state arrives in `requestState`, which servers must validate because it travels through the client, and answers arrive in `inputResponses`.

```python
def my_tool(request):
  if(request.requestState):
      state = decode(request.requestState)
  if(request.inputResponses):
      additionalInfo = decode(request.inputResponses)

  do_work(state, additionalInfo)
  if(more_info_needed):
    return IncompleteResponse();
  else
    do_more_work()
    return tool_result
```

Missing input leads to `IncompleteResponse()`, while sufficient input leads to `do_more_work()` and the tool result. SEP-2322 (created 2026-02-03) gives this Python-style sketch as the new style of elicitation.